**The "Generate GitHub App token" step and when to remove it**

"Generate GitHub App token" is the step in Anthropic's Claude Code GitHub Actions example workflows for Amazon Bedrock, Google Cloud's Agent Platform and Microsoft Foundry that authenticates to GitHub with a custom GitHub App. Its output fills the `github_token` line of the `anthropics/claude-code-action@v1` step. With the official Claude GitHub App, delete both that step and the `github_token` line. With GitHub's automatic token, delete the step and change the line as shown below, bearing in mind that GitHub doesn't trigger your CI workflows on commits made with that token.

```yaml
github_token: ${{ secrets.GITHUB_TOKEN }}
```